`subagents.predefined_agents` names the roster of a Claude Managed Agents (beta) agent: the cheaper workers or specialists to which it hands well-scoped tasks. Every member brings its own system prompt and tools. A member does its work in a separate session thread, a context-isolated event stream, and the developer can list those threads and stream them. Having a roster does not rule out an advisor, a model the agent consults mid-turn; one agent can have both. The field belongs to the `multiagent_20261001` type, whereas Amazon Bedrock takes only the older `coordinator` type and has no advisor models.